Each Claude request from a food-truck ordering platform carries two labels, city and cuisine, sent as separate lines by spelling one header name in two casings. A third header holds an encoded vendor ID. On the `anthropic` Python SDK 1.x, one label vanishes and the vendor header raises an error.

SDK 1.x merges `default_headers`, `extra_headers`, `with_options(default_headers=...)` and `ANTHROPIC_CUSTOM_HEADERS` case-insensitively. A later entry replaces an earlier header of the same name whatever its casing, including headers the SDK sets itself. Code that relied on both lines being sent uses one comma-joined value, a change the project owner should confirm. Separately, `bytes` header values now raise and must be decoded.

```python
# 0.x
extra_headers={"X-Tag": "austin", "x-tag": "tacos", "X-Vendor": vendor_bytes}

# 1.x
extra_headers={"X-Tag": "austin,tacos", "X-Vendor": vendor_bytes.decode()}
```

Projects with neither pattern usually have nothing to edit.